Owen, a platform engineer, is happy for a coordinator agent to start workers, but he does not want workers starting workers of their own or cancelling their peers. His draft passes one tool list to everybody.

The Claude Cookbook's async subagents pattern (recipe "Async multi-agent orchestration", Anthropic Python SDK with asyncio) gives helpers a narrower list. Each spawned helper gets a name from `hub.new_name()` (helper1, helper2, ...), where `hub` is the shared message hub. It then runs `run_agent`, the recipe's tool-use loop, as a background task stored in a `helpers` dict:

```python
h = hub.new_name()
helpers[h] = asyncio.create_task(
    run_agent(
        hub,
        h,
        system=f"You are {h}, a helper.",
        first_user_turn=f"{base}\n\n{suffix}".strip(),
        tools=[SLEEP, *BASE_TOOLS],
        extra_dispatch={"sleep": dispatch_sleep},
    )
)
```

`base` and `suffix` are the shared and per-helper instructions. `BASE_TOOLS` is `send_message` and `wait_for_message`; `SLEEP` defines the demo's `sleep` tool, handled by `dispatch_sleep`. Helpers do not receive the subagent-management tools `create_subagents`, `get_status` or `kill_subagents`.